Editing an open issue from the keyboard in the JIRA-like Canopy app means E for the summary, A for the assignee, L for labels and C for a comment, then Cmd+Enter to save and close or Escape to close the panel. Before opening an issue with Enter, a user on the board moves between cards with the arrow keys, selects with Space, self-assigns with M, and changes type with T or priority with P. These bindings appear in the keyboard shortcuts reference of `prompts/canopy/BUILD_PLAN.md` in Anthropic's archived anthropics/riv2025-long-horizon-coding-agent-demo repository.